**Does destroying a Claude Tag workspace resource wipe the workspace's settings? And what about a Bundle target?**

The two behave differently. When you destroy `anthropic_beta_claude_tag_slack_workspace`, Terraform only stops managing that Slack workspace, and the workspace keeps the settings it has.

Destroying `anthropic_beta_claude_tag_bundle_target` does change something in Claude Tag. A Bundle target is what attaches a Bundle to a channel or workspace, so destroying the resource detaches the Bundle.

In a plan that destroys both, expect the workspace's settings to stay and the Bundle to be detached. Both resources belong to Anthropic's Terraform provider and use the Claude Tag API, a beta limited to Claude Enterprise organizations.